**Writing a plugin eval case as a single file**

A `claude plugin eval` case doesn't need a Markdown prompt or separate grader files; everything can sit in one `case.yaml` (Claude Code v2.1.269 or later). With no `prompt.md` body available, the text sent to Claude goes in `execution.prompt`. With no filename to name each check, every entry in the `graders` list carries its own `name`, alongside the keys a `graders/*.md` file would hold in frontmatter. The rubric for a judge model, which would otherwise be the grader file's body, goes in the `criteria` key of the `llm` grader.